**Q: Hi all, we run some workloads on Amazon Bedrock and I build our analytics exports in Rust. Which Anthropic SDK version has the Bedrock caller types, and did it add anything to the analytics reports?**

Those came in version 0.2.0 of the Anthropic SDK for Rust, released on 2026-12-16. For Amazon Bedrock, it added two caller types: IAM user and root user. The analytics side got two additions in the same release. The analytics users report gained each user's tagged request count, and organization plugin analytics gained plugin IDs. If your exports still run on 0.1.0, the first public beta, upgrade to 0.2.0 or later to get these.